Before onboarding, contracting with or referring to a provider, an organization may want to see that provider's credentials, specialty and practice location. A research coordinator may want the same for a US clinical trial investigator known by name and state, asking, for example, "I have a clinical trial investigator named Dr. Sarah Johnson in Minnesota. Can you find her NPI and verify her credentials?" Claude answers such requests with the NPI Registry connector. A National Provider Identifier (NPI) record does not show that a license is active; the state licensing board does.